Essay feedback for a group of private schools is produced in bulk once submissions close. The grading tool gathers every pending essay into one large submission to Claude, and the developer now wants Anthropic to see which school each request came from.

With Claude API user profiles, each school has one profile, and its `uprof_` ID travels in the `anthropic-user-profile-id` header. Message Batches accept that header the same way Messages requests do, but a batch's header applies to every request in it. A mixed batch would attribute all the essays to whichever school's ID was sent.

The job should group pending essays by school and submit a separate batch for each one, with that school's ID in the header. Each ID comes from the tool's own customer record. A batch request that carries no ID isn't attributed to any end customer.